The status on Darnell's pull request says problems were found, yet he has scrolled through every changed line of his payment-form refactor and sees no comments. He wonders whether the reviewer reported anything at all.

His repository uses Code Review, the Claude Code feature that reviews GitHub pull requests. Inline comments on the diff are only one place where its findings appear. When the title of the **Claude Code Review** check run says issues were found and the diff looks empty, he should open the pull request's **Checks** tab and select **Claude Code Review**.

There, a severity table lists findings with their file, line, and summary. It includes findings whose inline comment GitHub rejected, so an issue that never reached the diff as a comment can still be read in the table and traced to its file and line.